**Claude apps gateway spend limits in a Cowork project**

An organization can set a spend limit in its Claude apps gateway. When a user working in a Cowork project reaches that limit, a card in the chat says so. A notice also appears above the message box, and it lets the user ask for more. This behavior belongs to projects in organizations that deploy Claude Desktop with their own model provider and have turned on the project coordinator.